**Abandoned checkouts and silent failures**

An on-call operator named Wen supports both the client and the server of a Model Context Protocol (MCP) integration. Half-finished checkout links linger for days, rejected links fail with a blank screen, and nothing records what happened.

The links come from URL mode elicitation, which sends users to a browser page and is asynchronous by design: such flows can take minutes or more, and some never complete. MCP proposal SEP-1036 (created 2025-07-22, status Final) says both clients and servers should log security events for audit purposes, implement timeout mechanisms for elicitation requests, and provide clear error messages for security failures. Wen files three tickets for each side: add timeouts, record security events, and replace the blank screen with an explanation.

SEP-1036 is kept as a historical record; authoritative requirements are in the current MCP specification.